An engineer at a freight logistics firm wants the tiniest possible service that approves employees' Claude requests, just to prove the wiring. With Inference hooks, a Claude Enterprise feature in which Anthropic asks your server for an allow or deny verdict, that service handles `POST`, reads the whole body, and returns HTTP 200 with JSON. This Python version does it:

```python
from http.server import BaseHTTPRequestHandler, ThreadingHTTPServer


class VerdictHandler(BaseHTTPRequestHandler):
    protocol_version = "HTTP/1.1"

    def do_POST(self):
        self.rfile.read(int(self.headers.get("Content-Length", 0)))
        verdict = b'{"action": "allow"}'
        self.send_response(200)
        self.send_header("Content-Type", "application/json")
        self.send_header("Content-Length", str(len(verdict)))
        self.end_headers()
        self.wfile.write(verdict)


ThreadingHTTPServer(("", 8000), VerdictHandler).serve_forever()
```

The `rfile.read` call drains the body, since transcripts can be megabytes. Setting `protocol_version = "HTTP/1.1"` keeps the connection open between verdicts. The server accepts unsigned requests too, so signature verification has to be added before enforcing.